Late in a long afternoon of rebuilding a recipe app's search feature, Claude Fable 5 writes "I'll now run the indexing script" and then ends its turn. No tool call follows. The developer wonders whether her harness is broken.

This is a known, rare behavior. Deep into a long session, Claude Fable 5 can occasionally state an intention in text without issuing the tool call, or ask permission when it already has enough to proceed. Replying "continue" or "go ahead and do it end to end" is enough to resume. A checkpoint instruction then defines which pauses are legitimate:

```text
Pause for the user only when the work genuinely requires them: a destructive or irreversible action, a real scope change, or input that only they can provide. If you hit one of these, ask and end the turn, rather than ending on a promise.
```